# How to stream thinking titles with the Python SDK

Thinking titles are brief status lines that describe Claude's current work while it reasons. A Messages API request needs three things to receive them:

1. Streaming.
2. `thinking.display` set to `"titles"`.
3. The beta header `thinking-display-titles-2026-12-01`.

The third item exists because titles are still a beta feature, offered on select models. Beta headers open up experimental features and new model capabilities ahead of their arrival in the standard API. In the Anthropic Python SDK, the header value goes in the `betas` list of a `client.beta.messages` call, and it must be there on every request that uses titles.

```python
import anthropic

client = anthropic.Anthropic()

with client.beta.messages.stream(
    model="claude-opus-5-6",
    max_tokens=16000,
    betas=["thinking-display-titles-2026-12-01"],
    thinking={"type": "adaptive", "display": "titles"},
    messages=[
        {
            "role": "user",
            "content": "Plan a staged rollout of a new search index.",
        }
    ],
) as stream:
    for event in stream:
        match event.type:
            case "thinking":
                print(event.thinking, end="", flush=True)
            case "text":
                print(event.text, end="", flush=True)
```

This example runs Claude Opus 5.6 with adaptive thinking. The `thinking` branch prints titles as they arrive, and the `text` branch prints the answer.

For data handling, a `/v1/messages` request with `display: "titles"` is eligible for zero data retention (ZDR), and restrictions apply to Covered Models. HIPAA is a different matter: titles are not eligible, and the API returns a 400 error when a HIPAA-enabled organization sends the titles beta header.